A form-filling service uses structured outputs on the Claude API, the feature that makes Claude's response follow a schema. Its code builds a fresh schema for each request from whichever fields a customer's form contains. Requests show an extra delay that the developer cannot trace to prompt length.

Schema compilation is a likely cause. A new or changed schema pays a one-time wait while it compiles, so a schema generated per request can pay that wait again and again. A compiled schema also stays cached only for a while after its last use, which means a rarely used one may have to compile again.

The remedy is stability. The developer stops generating schemas per request, settles on a small fixed set that covers the common forms, and keeps the tool set sent with the requests stable too. He then times the service again on real traffic.